**Do I need to check whether a "resumed" response is secretly a from-scratch rewrite because my token was bad?**

You don't. When the Claude API can't resume a turn under the Resumable Messages beta, it responds with an error, and it doesn't begin the turn over for you. Starting again is something you do yourself, by sending the request with no resumption token and none of the turn's blocks.

For the 400 `invalid_request_error` responses, look at `error.details.error_code` to learn the cause. The value is `resumption_request_changed`, `resumption_token_invalid`, `resumption_token_unusable` or `resumption_token_required`. Each code has its own fix, so branch on that field instead of treating all 400s the same.